**If a hook blocks my message on claude.ai, it's gone and never saved anywhere, correct?**

That's a mistaken assumption. Two different systems are involved. The Inference hooks system, which sends a Claude Enterprise organization's governed requests to its AI security server for an allow or deny verdict, holds no copy of its own of prompt or response content. All it stores is your hook configuration and activity metadata, for example verdicts, timestamps and request identifiers.

The Claude product you're using is the other system, and it stores prompts and responses according to its own data retention rules, with hooks enabled or not. So on claude.ai, a message blocked by a hook remains in the conversation, even though the denied request never reached the model.